Choppy sound from a Zoom Video SDK virtual microphone is smoothed out by sending on an exact 20 ms schedule. With `chunkInterval` set to `std::chrono::milliseconds(20)`, the loop subtracts the time already spent on a chunk and waits out the difference:

```cpp
auto elapsed = std::chrono::steady_clock::now() - startTime;
std::this_thread::sleep_for(chunkInterval - elapsed);
```

Both the diagnosis (inconsistent send timing) and this remedy appear under "Audio is Choppy" in the Zoom plugin's Windows "Send Raw Audio" example.